**When `user.tool_confirmation` returns a 400 error**

`user.tool_confirmation`, the event that allows or denies a paused tool call in Claude Managed Agents (beta), is valid only for a tool-use event whose `evaluated_permission` is `ask`. Send it for an event with any other outcome and the API rejects it with a 400 error. Calls that the server denied under the `auto` permission policy fall under this rule: your client cannot override those denials.